# Worked lookup: whose session is this, and which cost code?

A transcript page from the Compliance API's local session messages endpoint (Claude Enterprise only; local sessions run on users' machines) has the top-level fields `session`, `data`, and `next_page`. The `session` envelope answers most ownership questions:

```json
{
  "type": "compliance_local_session",
  "id": "clls_01HxKpLmNoPqRsTuVwXyZaBc",
  "organization_uuid": "9a1e0000-0000-0000-0000-000000000000",
  "workspace_id": "wrkspc_01SvYKoWVRVHoEbwESNvzYdR",
  "user": { "id": "user_01GpKpLmNoPqRsTuVwXyZaBc", "email_address": null },
  "product_surface": "cowork",
  "created_at": "2026-07-09T14:02:11Z",
  "updated_at": "2026-07-09T14:02:38Z",
  "tags": { "cost_code": "CC-4410" }
}
```

**Step 1: the person.** The `null` email says nothing about the account. This endpoint does not resolve addresses and returns `null` for everyone, so do not record the user as deleted. Get the address by joining `user.id` against the local session list, or by retrieving the session:

```bash
curl --fail-with-body -sS \
  "https://api.anthropic.com/v1/compliance/apps/sessions/local/clls_01HxKpLmNoPqRsTuVwXyZaBc" \
  -H "x-api-key: $ANTHROPIC_COMPLIANCE_ACCESS_KEY" \
  -H "anthropic-version: 2026-10-21"
```

**Step 2: the cost code.** Here `tags` gives `CC-4410`. Tags are labels that users in eligible Claude Enterprise organizations can set on a local Claude Code or Cowork session that isn't in a claude.ai project. No extra request is needed, because the list, retrieve, and messages endpoints all include `tags`, in the format of a chat's `tags` object.

**Step 3: the empty case.** Had the envelope shown `"tags": {}`, the conclusion "the user skipped tagging" would be only one candidate. The object is also empty when the latest call was made in a claude.ai project, when the session's organization isn't eligible for tags, or when that organization uses a customer-managed encryption key. Check those conditions before labeling the session untagged.